An auction house's inventory service wants a token in the `Authorization` header. A developer copied the token from a terminal, and a stray blank came along at the end.

In the Claude Tag API, a beta for Claude Enterprise organizations only, the fitting choice is a `bearer` credential on a Claude Tag Bundle. It adds HTTP headers to Claude's request and replaces any header of the same name. Its `headers` field lists objects, each with a required `name` and a required, secret `value`. Two rules govern `value`: it is the header's whole value, scheme included, and it can't start or end with a space. So the developer trims the token and writes the word `Bearer` in front:

```json
{
  "type": "bearer",
  "headers": [
    {"name": "Authorization", "value": "Bearer YOUR_TOKEN"}
  ]
}
```

This object is sent as the credential's `auth`.